"I clicked it and nothing happened," a postdoc in neuroscience told her labmate after starting the Claude Science desktop app on a Mac for the first time. She had waited half a minute for something to show up.

On macOS, the installed app opens from **Claude Science** in the Dock or the **Applications** folder. The first launch takes a few minutes because the app sets up its runtime and its starter Python and R environments. It then opens a new tab in the default browser, so the browser was the place to look. If no tab appears, the fix is to click **Claude Science** in the Dock.

This behavior belongs to the standalone app, which has closed. Access ended on December 16, 2026 (January 8, 2027 for Enterprise), it's no longer offered for download, and Claude Science is now in Claude.